**Q: I keep seeing Invezgo in the Claude marketplace. What is it?**

Invezgo is a plugin listed in the Claude marketplace that connects Claude to Indonesian stock market data. The data comes from the Indonesia Stock Exchange, which goes by the abbreviation IDX and is also called Bursa Efek Indonesia, or BEI. The listing sums up its market coverage as prices, broker summary, foreign flow, shareholders, financials and a screener. There is a personal side too: the plugin brings in your own Invezgo portfolio and watchlist, so Claude can work with both exchange-wide data and what you hold or follow in your Invezgo account.